**I'm new to this. I turned on streaming for `claude -p` and now my terminal is full of JSON. How can I see only the words Claude is writing?**

That JSON is expected, because Claude Code's `stream-json` format prints one event object per line. Pipe the stream through jq, a command-line JSON parser, and keep only the text deltas, which are the small pieces of newly generated text:

```bash
claude -p "Write a poem" --output-format stream-json --verbose --include-partial-messages | \
  jq -rj 'select(.type == "stream_event" and .event.delta.type? == "text_delta") | .event.delta.text'
```

The filter selects `stream_event` lines whose delta type is `text_delta` and prints their text. Two jq flags make the result readable: `-r` outputs raw strings with no quotes, and `-j` joins them without newlines so the tokens stream continuously.